Preparing a demo for his algebra class, a teacher named Kwame wants an agent to solve 3x² - 7x + 2 = 0 with the example calculator from the Claude Cookbook "Tool evaluation" recipe (September 2025, Python). The root-taking step returns an error.

That `calculator` tool errors on `sqrt`. The workaround is to raise the value to the power 0.5 with `**`, since `^` fails as well. In the sample report, the agent (the recipe's code sets the model to `claude-sonnet-4-6`) arrived at this value for the `expression` parameter after trying both `sqrt` and `^`:

```python
(-(-7) + ((-7)**2 - 4*3*2)**0.5)/(2*3)
```

It returned 2.0, the larger root. Swapping the plus for a minus returned the smaller root, 0.3333333333333333. The task took 4 calls and was marked correct with the response `2`.